**Can I tell `/claude-api hillclimb` "do five rounds and then come find me"?**

You can. That is the "N rounds" option: you type N, the loop runs that many rounds on your Claude app's eval, reports, and asks whether to continue.

Two other options exist. "Until plateau", the recommended one, keeps going until the target improves by less than a threshold (delta) for at least three consecutive rounds or a guardrail metric regresses outside noise, then reports. "One round at a time" proposes a change, runs, reports and asks again, which suits a developer who wants to steer each change.

Your pick does double duty as the stopping condition and the check-in cadence. Between check-ins the loop runs autonomously, so with N set to 5 you would hear the "continue?" question after the fifth round.